**400 responses under single sign-on in the Claude Enterprise Admin API**

A 400 response is what the Admin API returns when a Claude Enterprise organization using single sign-on attempts a write that its identity provider controls. Three cases exist:

- Invite creation returns 400 if the identity provider provisions users automatically (JIT or SCIM).
- Role updates return 400 if it manages roles (advanced SSO or advanced SCIM provisioning).
- Member removals return 400 if it manages membership (SCIM provisioning).

Each case depends on the specific task that the identity provider handles.